**I remember the Zoom plugin's OAuth docs saying to note the needed permission right in each function's comment, with both scope styles listed. Did I get that right?**

Yes. The scopes-architecture guide in the partner-built Zoom plugin, part of Anthropic's knowledge-work-plugins repository, recommends documenting each function's required Zoom scope in a code comment. Its example is `createMeeting(userId, meetingData)`, a function that creates a meeting for a user:

```javascript
/**
 * Create a meeting for a user
 * Required scope: meeting:write:admin (Classic) or meeting:write:meeting:admin (Granular)
 */
async function createMeeting(userId, meetingData) {
  // ...
}
```

The comment names one scope from each of Zoom's two types. Classic scopes are the broad ones, and granular scopes are the newer, more specific ones. The word "or" marks the two as alternatives for this function.